**Q: My understanding is that Emergent needed months to get Claude into production. Correct?**

No, it was much quicker. Emergent CEO Mukund Jha says in Anthropic's case study, "The API integration was straightforward—we had it running in production within two days." The two days covered only initial setup, though. The case study breaks the technical integration into three parts: two days for initial setup, one week to fully optimize prompts, and two weeks to restructure the entire agent architecture of Emergent's coding platform around Claude's capabilities.